`ant apply` is the CLI command recommended for provisioning Claude Managed Agents: agents and environments are written as version-controlled files, and `ant apply` syncs them. This divides the work in two. The CLI owns the control plane, meaning create and update operations. Application code, such as a TypeScript service, owns the data plane, meaning sessions started with the stored agent ID. Calls like `client.beta.agents.create` remain available for cases where provisioning must be programmatic.